After an application stops rewriting earlier turns, for example by no longer re-rendering its system prompt, the repair still has to be proven. Such edits invalidate later `thinking` blocks on Claude models with preserved thinking, including Claude Haiku 5.5. The proof is another eval run on the frozen input set, using the repaired harness with `drop_block` still set so that the Claude API drops any remaining invalid blocks. The three-arm protocol calls this run Arm 3.